**Q: How is the finished plugin packaged? Exact command, please.**

Once all customizations are applied, the cowork-plugin-customizer skill in Anthropic's knowledge-work-plugins repository has Claude zip the plugin directory into a file with the `.plugin` extension. The `setup/` folder is left out because it is no longer needed. The command is:

```bash
cd /path/to/plugin && zip -r /tmp/plugin-name.plugin . -x "setup/*" && cp /tmp/plugin-name.plugin /path/to/outputs/plugin-name.plugin
```

It moves into the plugin directory, zips its contents into `/tmp/plugin-name.plugin` with `-x "setup/*"` excluding the setup folder, and then copies the archive to the outputs folder. Claude then presents that `.plugin` file to the user for installation.